Planning, protecting and optimizing a schedule from inside Claude is the purpose given for one entry in the Claude marketplace. That entry is Reclaim.ai, whose listing says it puts intelligent time management directly into Claude. The one-line summary shown with the Reclaim.ai name reads "Advanced scheduling for personal and work calendars," which covers a user's private calendar as well as the one used for their job.